An analyst at a venture fund is sizing up chat-based shopping assistants in Latin America and needs to know whether any of them has reached real scale. Anthropic's customer case study on Zapia, the messaging assistant built by the startup BrainLogic, supplies three figures. Using Claude on Google Cloud, Zapia grew by 2.5 million users across Latin America in its first year. It generated over 90% positive user feedback. It handled hundreds of thousands of messages per hour. BrainLogic's CTO, Nicolás Loeff, commented on the feedback by saying that users like Zapia's quick responses and that "In general, sentiment has been very positive." The analyst can record these as numbers reported in Anthropic's case study.